**When Claude Tag updates something in one of our connected tools, whose name ends up in that tool's audit log?**

It depends on which credentials did the work. Claude Tag, which is Claude working in your Slack channels, has its own service accounts that your organization provisions in each tool. Anything it does through one of those connections is written to that tool's own audit log under the service account, just as any user's actions would be, so your security team sees it under an account it already watches.

The exception is work done with a member's personal connectors. Those actions are recorded under that member's name instead of Claude Tag's account, so a search for the service account alone won't surface them.